Claude, the AI assistant made by Anthropic, can be used to create visualizations. On a project, these help a person work through the parts that just aren't clicking. The Claude 101 course on Claude Academy presents this as one of the ways Claude can act as a collaborator on a project at work.